**Hostname matches exactly, but Claude Tag is still blocked**

*Domain entry spelled right, bundle applies to the channel, still blocked. What else?*

Three properties of the request can still stop it at Agent Proxy, the proxy that carries Claude Tag's sandbox traffic.

- **Port:** if the service listens on anything other than 443, that port must be listed on the entry.
- **A block:** look through the bundles that apply to the channel for entries showing a **Blocked** badge, since a blocked domain may cover the request.
- **Method:** an entry set to **Read-only** won't pass `POST`, `PUT`, `PATCH`, or `DELETE`. New entries are **Read-only** unless you change them, so a host that needs `POST` requires **All methods** or **Custom** under **Advanced**.